**Tool choice and mid-turn changes under thinking**

Tool choice and changes made during a turn are each subject to rules when thinking is combined with tool use on the Claude API. These two rule areas sit beside the rules for which blocks to send back and where thinking appears in a tool loop. An application on Claude Platform that sets tool choice, or that alters something while a turn is under way, should be checked against them as soon as thinking is part of its requests.